# Flashcards: web and sandbox server tools on the Claude API

**Front:** Where do web search, web fetch and code execution run?
**Back:** On Anthropic's infrastructure. They are server tools, like advisor, tool search and the MCP connector.

**Front:** Which Anthropic-defined tools does your own application execute?
**Back:** The client tools: memory, bash, text editor, computer use, browser use and wait. Both kinds share the `tools` array with user-defined tools.

**Front:** What prompts a new `_YYYYMMDD` version of a tool?
**Back:** A change in behavior, schema or model support. Older versions stay available so existing integrations keep working.

**Front:** What do `web_search_20260209` and `web_fetch_20260209` add?
**Back:** Dynamic content filtering, over `web_search_20250305` and `web_fetch_20250910`.

**Front:** Which version introduced cache bypass?
**Back:** `web_fetch_20260309`.

**Front:** What is new in `web_search_20260318` and `web_fetch_20260318`?
**Back:** Response-inclusion control. Old and new web versions are all current, so select by the capability you need.

**Front:** Which code execution type is Python-only?
**Back:** The legacy `code_execution_20250522`. `code_execution_20250825` adds Bash and file operations.

**Front:** How do the two 2026 code execution versions differ?
**Back:** `code_execution_20260120` adds programmatic tool calling from within the sandbox. `code_execution_20260521` discloses the per-cell time limit in the tool description. New and old are both current.

**Front:** How can code tell whether a model accepts web search or code execution?
**Back:** Use the Models API. Support differs by tool and by tool version.